**Q: How do I set up a client for Claude in Go and hand it my key? I looked for `anthropic.WithAPIKey` and can't find it in the example.**

`WithAPIKey` comes from a different package. In the Anthropic SDK for Go, you create the client with `anthropic.NewClient(...)`, and you configure it by passing options from the `option` package, which has its own import path, `github.com/anthropics/anthropic-sdk-go/v2/option`. Import both packages:

```go
import (
	"github.com/anthropics/anthropic-sdk-go/v2"
	"github.com/anthropics/anthropic-sdk-go/v2/option"
)
```

Then build the client with the key as an option:

```go
client := anthropic.NewClient(
	option.WithAPIKey("my-anthropic-api-key"),
)
```

Replace `"my-anthropic-api-key"` with your own key. The resulting `client` is what you use to call the Claude API, for example through `client.Messages.New`.